**Choosing an effort level again**

Which effort level suits a workload on Claude Fable 5.2? Your own evals answer that, so run them across the levels again after migrating, even if you already did so on Claude Opus 5. This repeat comparison is the effort sweep. Cost and latency need fresh baselines alongside it, and standard prices have changed: $8 USD per million input tokens and $40 USD per million output tokens, up from $5 USD and $25 USD. Also reread any prompts, skills and instructions designed for earlier models.